The skill `fix-stuck-session` is included in the Cowork Session Fixer plugin in the Claude marketplace. It fixes the Claude Cowork bug whose message reads "RPC error: process with name already running". The skill's description also says when to use it: when the user reports symptoms such as "process already running", "RPC error" or "session won't load".